**Q: New to this. On the Inference hooks page in claude.ai, the enforcement switch stays off and has a "Requires endpoint" label. What am I missing?**

Your Claude Enterprise organization hasn't saved an endpoint yet. The endpoint is the address of your AI security server, the service that receives verdict requests and answers allow or deny. Until one is saved, **Enforce verdicts** stays off with the **Requires endpoint** badge, and the page warns that prompts aren't being inspected yet.

Click **Configure** to open the **Set up endpoint** dialog box, enter the **Endpoint URL**, and click **Next** to save. Only `https://` URLs are accepted. Once the endpoint is saved, the button reads **Edit**.